**Q: What happens to stuff I just leave on claude.ai/design?**

Your original projects stay in standalone Claude Design until it closes on December 14, 2026, and the ones that have moved to Claude are read-only there. Anything left behind is deleted some time after the site closes, per Anthropic's data retention practices. Move the projects you want to keep to Claude, or download them, before December 14.

Chats with Claude and comments on projects can't move and aren't part of downloads. They stay in the standalone version and are deleted after it closes too, so save anything you need from them before that date.